Anthropic's post "Preparing your security program for AI-accelerated offense" advises reducing time-to-patch on internet-exposed systems and gives specific targets. It recommends patching internet-facing applications within 24 hours of an exploit becoming available, and within days for other vulnerabilities. The targets sit under the post's first recommendation, "Close your patch gap."